# A Conversation About the Claude Sonnet Price List

*A product manager and an engineer go over Claude API rates, in USD per million tokens.*

**PM:** Six Sonnet versions are listed. How many base prices is that?

**Engineer:** Two. Claude Sonnet 5.6, Sonnet 5.5 and Sonnet 5 cost $2 for input and $10 for output. Claude Sonnet 4.6, Sonnet 4.5 and Sonnet 4 cost $3 and $15.

**PM:** My notes say Sonnet 5 was supposed to get more expensive.

**Engineer:** At launch, $2 / $10 was announced as introductory pricing through August 31, 2026, with a rise to $3 / $15 scheduled for September 1, 2026. That increase will not occur. The $2 / $10 rate is the standard price.

**PM:** So leaving Sonnet 4.6 cuts our cost by a third?

**Engineer:** Per token, yes. Per document, less. Claude Sonnet 4.6 and earlier models use the previous tokenizer. Claude 4.7 and later models, plus Claude Mythos Preview, use a newer one that produces approximately 30% more tokens from identical text. Input that counts as 10 million tokens on Sonnet 4.6 costs $30. Around 13 million tokens on Sonnet 5 costs about $26.

**PM:** Can I rely on 30%?

**Engineer:** Only as an approximation, because the exact increase depends on content and workload shape. The newer tokenizer also contributes to those models' improved performance on a wide range of tasks.

**PM:** What about the two oldest versions?

**Engineer:** Both are retired, though retired models may remain on other cloud platforms. Claude Sonnet 4.5 is still on Amazon Bedrock (bedrock-runtime), and Claude Sonnet 4 is still on Claude Models on Google Cloud (Google managed). Claude Opus 4 has the same Google Cloud exception, and Claude Opus 4.1 has that one plus Bedrock.